A hospital supply distributor has a budget audit script that prints every employee's monthly Claude cap. Forty rows show the same `spl_` identifier in their `spend_limit_id` field, and the analyst wants to see the configured limit behind it.

The Spend Limits API, available to Claude Enterprise organizations only, fetches that row: `GET /v1/organizations/spend_limits/{spend_limit_id}` returns one configured spend limit by ID. The call needs an Enterprise Admin API key with the `read:spend_limits` scope. In the Python SDK:

```python
import anthropic

client = anthropic.Anthropic()

spend_limit = client.beta.organization.spend_limits.retrieve(
    "spl_01AbCdEfGhIjKlMnOpQrSt"
)
print(spend_limit.id, spend_limit.amount or "none")
```

A `null` amount on a configured row only means that no numeric limit is set. To tell unlimited from included-usage-only, read the member's row from `GET /v1/organizations/spend_limits/effective`.